**Two Claude Cowork workflows compared: metrics reporting and campaign intake**

Anthropic's webinar "Claude for Marketing Ops and Analytics" teaches viewers to build two workflows in Claude Cowork, both drawn from the work of Anthropic's marketing team. One concerns reporting and the other concerns campaign operations, and Anthropic describes the result of each in different terms.

| | Reporting workflow | Campaign workflow |
|---|---|---|
| What it handles | A weekly metrics report | The campaign ops intake process |
| Result stated by Anthropic | Two hours to put together, down from two days | Fully automated |
| What the webinar shows | How the team rebuilt the report | An example webinar build that completes steps across multiple systems |

The reporting workflow is described by time saved: Anthropic says the rebuilt report takes two hours where the earlier version took two days. The campaign workflow is described by its degree of automation and by its reach across tools, using systems like Slack, Salesforce, HubSpot and Goldcast.

Two further topics surround these workflows. The getting-started portion covers setting up Claude Cowork with the connectors and skills that marketing ops (marketing operations) workflows need. Another portion picks up once a report exists, and shows how to turn reports into shareable dashboards and into follow-up tasks that a team can act on.